Memory stores attached to a Claude Managed Agents session are held by Anthropic even when the environment is self-hosted (`config.type: "self_hosted"`, meaning tools execute in a container you control). Their contents are copied into your sandbox for the session, and changes made to memory sync back to Anthropic. The agent's skills follow the same inbound path: Anthropic stores them and they are copied into the sandbox for the session.